A developer keeps several Claude Code sessions in terminal tabs and relies on each tab's reported status to know when to return. One session showed as finished while a test run was still going in the background, and he switched over for nothing.

The status comes from Program Status Protocol reports, also known as OSC 7501, and Claude Code 2.1.326 improved them in two ways. First, the reports now list three kinds of work:

- background commands
- monitors
- MCP tasks

Second, a session that is waiting on any of them shows as working instead of done. On 2.1.326, the session with his background test command is reported as working while it waits, and that command is listed in the report.